Eight stages take a Unity app built on the Zoom Video SDK from its first backend call to its final cleanup. Three come before the session is joined: obtaining a token from the backend, initializing the Unity wrapper and binding SDK events. Joining follows, then mapping state to the Unity scene/UI and handling media and participant updates. Leaving the session and disposing of the wrapper and resources close the sequence. This ordering comes from the Unity Lifecycle Workflow, part of the Zoom plugin's Video SDK skill under the partner-built folder of anthropics/knowledge-work-plugins on GitHub.